# Near-miss review: the repository cleanup that almost dropped the setup file

**Background.** The team was retiring `acme-claude-retention`, a Google Cloud bucket used as customer-owned storage for Enterprise Frontier Safeguards (EFS, in beta). Terraform manages it through the setup file.

**What happened.** All workspaces were off the bucket and test requests produced no new objects. An engineer proposed deleting the setup file from the repository as unused. A reviewer blocked the change.

**Why it mattered.** When the file is missing, Terraform plans to destroy everything that remains in the state, and `prevent_destroy` no longer blocks it. The file has to stay with its state.

**A second finding.** The engineer also planned to revoke Anthropic's access that day. That was premature. After it stops writing, Anthropic still needs access to read stored data and to delete expired data.

**Corrected plan.**

1. Stop the pipeline that applies the file, since a `terraform apply` brings Anthropic's grants back.
2. Contact the Anthropic account team and wait for confirmation that Anthropic has stopped using the bucket.
3. Remove Anthropic's grants alone, using the values from the last apply:

```bash
terraform destroy \
  -target=google_storage_bucket_iam_member.object \
  -target=google_storage_bucket_iam_member.list \
  -target=google_storage_bucket_iam_member.bucket \
  -target=google_storage_bucket_iam_member.review_object \
  -target=google_storage_bucket_iam_member.review_bucket \
  -var "project_id=acme-claude-storage" \
  -var "project_number=123456789012" \
  -var "organization_id=8a3f2c1e-5b7d-4e9a-a1c6-2f4e8d0b7c35" \
  -var "bucket_name=acme-claude-retention" \
  -var "region=us-east5"
```

4. Approve the plan only if it shows no additions, no changes, and no destroyed resource of any type other than `google_storage_bucket_iam_member`.

**Alternative rejected.** Someone suggested disabling the bucket's key and skipping the destroy. Anthropic's access would survive that, because the accounts can still list and delete.